**Did Super Teacher just pick Claude without trying anything else?**

It tried several alternatives. Anthropic's case study says Super Teacher, an AI tutoring platform for elementary schools, evaluated AI models from Google Research, Meta, OpenAI and others. The evaluation took place through regular internal hackathons. Founder Tim Novikoff reported the outcome in these words: "According to our engineers, Claude consistently outperformed other models." That result is the judgment of Super Teacher's own engineers as relayed by Novikoff, and it came before the company's decision to commit to Anthropic.